In the `node:24-alpine3.21` image, `~/.local/bin` is not on PATH, and that is where the Claude Code installer puts the `claude` command. A GitLab job using this image therefore has to run `export PATH="$HOME/.local/bin:$PATH"` after installing with `curl -fsSL https://claude.ai/install.sh | bash`. Ahead of both commands, `apk add --no-cache bash curl jq git aws-cli` supplies the job's tools. All three lines appear in the `before_script` of the Amazon Bedrock job example for Claude Code GitLab CI/CD, which is in beta.